If the backend that issues Zoom Video SDK signatures (authorization JWTs) is not placed behind a same-origin proxy, it can be set to accept requests from the frontend's domain. On Express.js that means listing the app's real domain in place of the placeholder and enabling credentials.

```javascript
const cors = require('cors');
app.use(cors({
  origin: ['https://your-domain.com'],
  credentials: true
}));
```

An HTTPS page that calls an HTTP API is mixed content and will be blocked by browsers, the Zoom plugin's `build-zoom-video-sdk-app` skill warns. That skill presents this approach as Option 2, CORS Configuration.